**Recognizing a spend limit increase request in Claude API JSON**

The value `"spend_limit_increase_request"` in a `type` field marks a request object in the example response of List Spend Limit Increase Requests, a beta organization endpoint of the Claude API. In that example, timestamps appear in `created_at` and `resolved_at`, user objects in `actor` and `resolved_by`, the value `"daily"` in `period`, and `{"type": "decision"}` in `resolution`. The remaining fields are `id`, `status` and `spend_summary`. These objects fill the `data` array returned by `GET /v1/organizations/spend_limit_increase_requests`.